If an organization overpays a Claude Team plan invoice, or receives a credit note for a partial refund of one, a credit can sit on its account. Nobody has to redeem it, because it is put toward upcoming invoices automatically and may cover some or all of the total. Reading it as an extra charge or a price reduction would be a mistake. On invoices for Team plans bought directly on the web, that use of existing credit appears as the "Applied balance" line.